**Test plan: regression cases for an extended thinking client on Claude Haiku 4.5**

*Scope.* The client calls the Claude API with `claude-haiku-4-5-20251001` and extended thinking, the deprecated setting that sets a fixed thinking budget in `budget_tokens`. Interleaved thinking (thinking after tool results) is not in use.

*Case 1: budget boundaries.* With `max_tokens` at 6,000, the client's validator should accept budgets of 1,024 and 5,999 and refuse 1,023 and 6,000. The floor is 1,024, and without interleaving the budget must be strictly less than `max_tokens`, so equality is a failure.

*Case 2: the assistant turn survives a tool loop.* Run a tool call, capture the follow-up request, and assert that the assistant turn is complete and opens with its thinking block. A status check can't catch this bug. When the turn in progress starts without a thinking block, the API serves the request with thinking off and returns no error.

*Case 3: no trailing prefill.* Assert that no outgoing request ends with a prefill, which is assistant text supplied by the client. A prefill at the end switches thinking off just as quietly as a block dropped in a tool loop.

*Case 4: one budget per conversation.* Replay a conversation of ten requests and assert that `budget_tokens` is identical in all of them. The value is part of the cached prompt, so altering it midway causes cached messages to miss, and cache hits can drop to zero.